A freshly scaffolded TypeScript project for the Claude Agent SDK ends up with three key files. One is `package.json`, generated by `npm init -y` and then given type "module" plus scripts that include "typecheck". Another is `tsconfig.json`, configured to suit the SDK. The third is the starter code, a basic query example placed in `index.ts` or in `src/index.ts`. That layout is what the setup plan of `/new-sdk-app`, the project-creation command in the agent-sdk-dev plugin, calls for when the user picks TypeScript.